Two samples, Sample_A and Sample_B, produce two CSV rows when cell counts stored as ASM JSON are flattened. Each sample is an entry in a `measurement-document` array, with quantities written as `value` and `unit` pairs:

```json
{
  "sample-identifier": "Sample_B",
  "viable-cell-density": {"value": 1800000, "unit": "(cell/mL)"},
  "viability": {"value": 88.7, "unit": "%"}
}
```

Moving outward, that array sits beside the analyst and measurement time in a `measurement-aggregate-document`, which lies in the `cell-counting-document` array. The outermost `cell-counting-aggregate-document` contains that array and the `device-system-document`. This simplified example appears in the flattening guide of the instrument-data-to-allotrope skill from Anthropic's Bio-Research plugin.